Students at a sailing school chat at length with a tutor built on `claude-opus-5-6`. After one refusal and a handoff to a backup model, the developer worries that each follow-up message will try the first model again, draw another refusal, and add a wasted attempt to the bill. He starts sketching his own flag to remember which conversations were refused.

Server-side fallback, which retries refused requests on another model, already has a mechanism for this. If the later turns of the conversation keep the `fallbacks` field, sticky routing skips the first model. A skipped attempt is not billed, so he avoids paying for a try that was likely to be declined.

One side effect belongs in his estimate: a turn that sticky routing served receives no fallback credit. The feature is in beta (header `server-side-fallback-2026-07-01`) on the Claude API and Claude Models on Google Cloud (Anthropic managed).